The trace URL for a Claude Managed Agents session follows the pattern `https://platform.claude.com/workspaces/default/agents/sessions/${session.id}`, where `session.id` comes from the object returned by `client.beta.sessions.create`. The `default` segment is correct for an API key in the Default workspace. For a key in any other workspace, that segment has to be replaced with the workspace ID. This TypeScript line prints the link:

```typescript
console.log(`Trace: https://platform.claude.com/workspaces/default/agents/sessions/${session.id}`);
```